**How to reuse the MongoDB retrieval builders outside fraud review**

The four pipeline builders in the Claude Cookbook's MongoDB Atlas example for Claude Managed Agents (Python, `pymongo`, published June 22, 2026) are generic shapes. These steps move them to another domain.

1. **Vector search.** Embed your text with any model and point `build_vector_pipeline` at your field. The example's `$vectorSearch` stage uses `"path": "embedding"`.
2. **Full-text search.** Set the searchable paths; the example passes them to `$search` as `LEXICAL_PATHS`.
3. **Hybrid search.** Both `$rankFusion` inputs have weight 1 by default. To favor semantic or lexical results, add weights to the stage:

```python
"combination": {"weights": {"vector": w, "lexical": w}}
```

   Check the server first, because `$rankFusion` needs MongoDB 8.0 or later. All Atlas clusters current on June 22, 2026, including free M0, met that bar, so `supports_rank_fusion(version)` rejects only an older self-hosted server behind `MONGO_URI`.

4. **Graph traversal.** The fraud version of `$graphLookup` chains accounts to expose a network such as a circular money-flow ring:

```python
"connectFromField": "recipient.account_number",
"connectToField": "sender.account_number",
```

   Change these two fields to your own relationship, such as citations, org charts or supply chains. The companion `summarize_ring` function computes fraud signals (`network_size`, `circular_flow`, `suspicious_patterns`) from the resulting chain. The example treats this output as a relationship signal and leaves it out of the similarity ranking on purpose.

5. **Expose the builders to the agent.** Declare each as a `type: "custom"` tool. A call from the agent pauses the session; your application runs the handler with `pymongo` and returns the result as JSON. The agent works from that JSON and never touches the database or its connection string.